A fantasy-football helper can no longer read league rosters, although the league service's status page shows no outage. The developer needs a short list of suspects.

The helper is built on Claude Managed Agents (beta), with the league service connected as an MCP (Model Context Protocol) server and its credential kept in a vault, a collection of registered credentials attached at session creation. The session emitted `session.error` with the type `mcp_authentication_failed_error`. Three situations produce it:

1. The server rejected the credential from the attached vault.
2. The server demanded authentication, and no matching credential was configured.
3. An OAuth token refresh failed.

For the second case, the developer confirms that the session received the right `vault_ids` and that a credential's `mcp_server_url` refers to the server's declared `url`, since matching is by URL. The first and third point at the stored credential itself.